**`output_tokens` on an `advisor_message` iteration**

`output_tokens` on an `advisor_message` entry in `usage.iterations` shows how close the corresponding advisor call came to its cap. It applies to the advisor tool (`advisor_20260301`, beta on the Claude Messages API), in which an executor model consults a higher-intelligence advisor model. Compare the figure with the `max_tokens` value on the tool definition. Since that cap applies to each call independently, check every entry against the full cap and not the sum of the entries.